**`claude --safe-mode`: managed configuration that turns off**

`claude --safe-mode` starts Claude Code with customizations disabled, and in an organization-managed setup it switches off part of the managed configuration as well. Managed skills, managed `CLAUDE.md` files, and managed MCP servers are turned off. So are the skills, agents, commands, and MCP servers that come from force-enabled plugins. Other managed items stay on, including the policy in managed settings, so safe mode doesn't remove everything the organization set.